A legal team's tools and Claude's memory of that work can be kept apart from an engineering channel in Slack. The way to do it is to attach the sensitive credentials or repositories to a private channel instead of the workspace level, which reaches every public channel. Such a channel still inherits the workspace's permissions and memory. This is the private channel access level of Claude Tag, offered in beta on Team and Enterprise plans.